**Can outsiders verify Anthropic's neutrality claims?**

*I'm skeptical by nature. A company saying its own AI is politically fair doesn't mean much if the test is locked away. Do we just have to take Anthropic's word?*

You don't have to, because the test data is not locked away. Anthropic reports that its models maintain a high level of neutrality in its political bias testing, an evaluation that asks Claude about the same political topic from two perspectives and compares the responses. It has made the dataset for that evaluation available to the public, so anyone can run the same tests and give Anthropic feedback. The neutrality finding is Anthropic's own result from its testing, and the public dataset lets you check it yourself.